Kenji maintains a ticket classifier and wonders whether asking Claude to reason before answering makes results steadier when the output involves random sampling, or whether longer replies just add noise.

The Claude Cookbook classification guide has recorded evidence from Promptfoo, an open-source prompt testing toolkit. The run used the older `claude-haiku-4-5` on 68 tickets and varied `temperature`, the sampling randomness setting. RAG with chain-of-thought (retrieved example tickets plus step-by-step reasoning before the label) scored 95.59% at temperatures 0.0, 0.2 and 0.8, and 94.12% at 0.4 and 0.6. The narrow spread suggests that chain-of-thought reasoning stabilizes outputs regardless of sampling randomness.

Kenji can read this as support for keeping the reasoning step. The temperature comparison applies only to that recorded run, because current Claude models do not accept `temperature`.